The wrapper script at a bakery-ordering chatbot company sends all command output to the bin and reports only whether a step passed. Today the step that connects the company's Amazon S3 bucket was turned down, and nobody can say why.

That step is an Admin API call, made with the `ant` CLI, for customer-owned storage. This feature of the Enterprise Frontier Safeguards (EFS) beta keeps a workspace's Sealed Safety Data in a bucket in your own cloud account. When the API refuses such a request, the CLI prints the whole response body, and the field to find in it is `error.details.error_code`. The fix is to stop discarding the output and read that field. A team calling from an SDK, such as Python or Java, finds it in a similar place: the call fails with an error whose text holds the complete response body.